**If we put the Claude apps gateway in front of Claude Code, am I right that adding or removing a developer is handled in our identity provider?**

You are right. With Anthropic's Claude apps gateway, onboarding a developer means adding them to your organization's Identity Provider (IdP), the system that manages corporate logins, such as Okta or Microsoft Entra ID. Offboarding means removing them from it. The gateway authenticates developers against the IdP and keeps the upstream credential itself. Anthropic contrasts this with the earlier way of running Claude Code on Amazon Bedrock or Google Cloud, where each developer had a cloud credential provisioned for them.